A game studio has a build agent whose tool calls are served by a ready-made helper from the SDK, installed a while ago. The team wants the agent to keep chatting while asset builds run, and it wants to know how many builds could hit its machine at once.

Async tools in Claude Managed Agents (beta, header `managed-agents-2026-04-01`) fit the first goal, since they let the agent work and respond while its tool calls run. A client that serves calls with `EnvironmentWorker` or the session tool runner has to update to the latest version before using async tools, so the upgrade comes first.

For the second question, both helpers have an option that governs how many calls run at the same time. It is named `max_concurrent_calls`, spelled `maxConcurrentCalls` in TypeScript and `MaxConcurrentCalls` in Go. That option is the one the studio should look at for its build machine.